**Q: How can my PHP app see how many Claude API requests it has left under the rate limit? I'd also like that information when a call fails.**

Look at the response headers. In the PHP SDK, make the call through `->raw`, which returns the HTTP response, then read each header with `getHeaderLine()`:

```php
$response = $client->messages->raw->create([
    'model' => 'claude-opus-5-6',
    'maxTokens' => 1024,
    'messages' => [['role' => 'user', 'content' => 'Hello']],
]);

echo $response->getHeaderLine('anthropic-ratelimit-requests-remaining'), "\n";
echo $response->getHeaderLine('anthropic-ratelimit-tokens-reset'), "\n";
$message = $response->parse();
```

The last line recovers the normal message result. When the call ends in an error, the headers come from the exception: catch it as `$e` and read them from `$e->response`.